**edit-podcast-recording (Descript plugin for Claude)**

`edit-podcast-recording`, part of the Descript plugin for Claude, turns a raw podcast or interview into a finished episode. It removes filler words, retakes, and pre-show chatter, and it adds the user's intro, outro, or music. The Claude marketplace listing notes that video shows also get speaker cuts as part of the edit.